**Where does the question go when documents share the message?**

It goes in the same list as the documents. In this Anthropic Python SDK example for the Messages API, two retrieved passages come first and the user's question comes last, all within one user turn. Each passage is a `search_result` block with separate labels and text and with citations enabled, while the question is an ordinary `text` block. Managed Agents does not accept this layout.

```python
from anthropic.types import TextBlockParam, SearchResultBlockParam

content = [
    SearchResultBlockParam(
        type="search_result",
        source="kb://gym-hours",
        title="Opening Hours",
        content=[TextBlockParam(type="text", text="The gym opens at 6 a.m. on weekdays.")],
        citations={"enabled": True},
    ),
    SearchResultBlockParam(
        type="search_result",
        source="kb://gym-pool",
        title="Pool Schedule",
        content=[TextBlockParam(type="text", text="The pool closes on Mondays.")],
        citations={"enabled": True},
    ),
    TextBlockParam(type="text", text="Can I swim on Monday morning?"),
]
messages = [{"role": "user", "content": content}]
```